An operations engineer looks for his deploy buttons above the Claude Code prompt in the terminal and finds a single dim line:

```text
▸ plugin panel hidden · ctrl+x ctrl+a or click to show
```

The band, the area above the prompt where mods (plugins that draw their own interface) put content, has been collapsed. A collapsed band hides everything mods draw there and shows this one row, which names the expand keys as he has them bound.

To get the buttons back, he presses those keys, here Ctrl+X then Ctrl+A, or clicks the row if he uses fullscreen rendering. Until he does, nothing presses a button in the band, and Ctrl+X then Tab skips it. If the band had keyboard focus at the moment he collapsed it, that focus went back to the prompt.